**Keeping conversation state across turns in a hosted Claude Agent SDK agent**

A multi-turn agent needs its process either to retain conversation state or to rebuild it on later turns. The Claude Cookbook's Python server, `server.py`, does so with two pieces: a `/data` volume that stores sessions and `resume=` to pick one back up. This works the same on Docker (tier 1b), Modal (tier 2) and Kubernetes (tier 3), where the only variables are the route callers take and the party keeping the process running. The Claude Agent SDK hosting guide calls these patterns 2 and 3, long-running and hybrid sessions.